npm, Yarn, pnpm and Bun are the four Node.js package managers installed in cloud sandboxes, the Anthropic-managed Linux containers of Claude Managed Agents (beta). They accompany two runtimes. The `node` command runs Node.js 22, the default. Node.js 24 is installed too and is activated for the current shell this way:

```bash
source use-node-24
```

This tooling describes `cloud` environments; a self-hosted sandbox has whatever its worker provides.